A consultant belongs to two Anthropic organizations: her employer's, and a sandbox from an old side project. Today she is connecting the AWS account for a real-estate listing writer, and her browser still holds last week's session. She isn't sure which organization she is acting as.

It pays to check, because the Verification Portal links a cloud account from whichever organization is signed in, and she can't move the account to a different one herself. A move would require the Anthropic account team or Anthropic support.

The check takes a moment. The name of the current organization sits at the bottom of the portal's sidebar. Clicking that name lets her select another organization. She sees the sandbox listed there, switches to her employer's organization, and only then clicks Link account.